Microsoft Foundry, Amazon Bedrock, and Claude Models on Google Cloud (Google managed) share a trait that affects zero data retention (ZDR): on each of them, ZDR can cover the whole account, project, or subscription. A platform that offers ZDR to end customers (its own customers, approved by Anthropic after applying) should therefore ask its Anthropic account team how to send the approved traffic.